**Q: Suppose we upgrade to Claude Mythos 5.2 and then have to roll back to Claude Mythos 5. Will in-progress conversations start throwing errors over their thinking blocks?**

They won't fail for that reason. Claude Mythos 5 can't read the `thinking` blocks that Claude Mythos 5.2 wrote, so the API drops them and the request still succeeds. What you lose on rollback is the reasoning held in those newer blocks.

Compatibility runs one way. Going forward, from `claude-mythos-5` onto `claude-mythos-5-2`, a conversation retains its earlier reasoning, because Claude Mythos 5.2 reads the blocks from Claude Mythos 5. Keep passing the blocks back unchanged. Access to Claude Mythos 5.2 is limited to organizations verified through Anthropic's verification programs.